# Troubleshooting: a Claude Code `Notification` hook stays silent

A `Notification` hook runs your shell command when Claude Code raises the notification type named in its `matcher`. Start by typing `/hooks` at the Claude Code prompt and confirming that the hook is listed under `Notification`. If it is, compare your symptom with the conditions below.

**No alert for a permission request.** `permission_prompt` is not immediate: the prompt for a tool use or for a sandboxed command's network request must have waited about six seconds. The timing also differs between a terminal and Claude Desktop, the VS Code extension or other hosts that answer permission requests through the Agent SDK. If only sandboxed network requests go unreported in a terminal session, update to v2.1.246 or later.

**A background session ended unannounced.** Check whether agent view was open. `agent_completed` reports both finished and failed background sessions, but never while agent view is closed.

**Sign-in completed without `auth_success`.** That type marks completed authentication. When a claude.ai sign-in from a terminal session completes and Claude Code can't save the new credentials to its credential storage, `auth_storage_failure` fires in its place. That matcher needs v2.1.288 or later.

**The usage limit reset, yet `quota_auto_resume_fired` never came.** A sleep longer than about 30 minutes across the reset of a claude.ai usage limit fires `quota_auto_resume_stale`, and Claude Code holds until you press `Enter`. After a shorter sleep it continues and fires `quota_auto_resume_fired`.

**You cancelled the wait and expected `quota_auto_resume_disabled`.** It ignores `Esc`, `Ctrl+C` and **Don't continue automatically**. It fires when Claude Code ends the wait without continuing, for example because the continued task kept hitting the limit or was blocked before reaching the model. All `quota_auto_resume_*` matchers need v2.1.234 or later.